**The single result of a custom tool call**

A custom tool call in Claude Managed Agents (beta) has exactly one result. In a session with async tools, this means a running custom tool can't send progress along the way. To update the agent, send a message instead. The primary thread is the one that reads it, and that holds even when a subagent made the call that the update is about.